# Self-test: everyday changes in Claude Code 2.1.348

All five questions concern Claude Code 2.1.348, released on December 15, 2026.

**Questions**

1. A `/code-review` run in the terminal on Opus 5.5, below max effort, reports no minor findings. Why, and how do you see them?
2. Can the Artifact tool publish a 22 MiB file? Could it do so before this release?
3. You signed out in VS Code and signed back in. What happened to Remote Control in your open chats?
4. Which keys select text and open a link in fullscreen mode?
5. Git Bash takes over 10 seconds to start on your Windows PC. What might your `ssh` setup need?

**Answers**

1. The release changed `/code-review` to look for missed bugs and hide minor findings, in the terminal and cloud, on Opus 5.5 and Fable below max effort. `--include-nits` or `--include-pre-existing` shows them.
2. Yes, since the ceiling for pages and files rose to 23 MiB. Earlier it could not, because pages and text files stopped at 16 MiB and other files at 15 MiB.
3. Signing out was changed to turn it off. Run `/remote-control` after signing in to turn it on again.
4. The added keys were `Shift+Left`, which at an empty prompt shows a cursor to select from, and `Ctrl+]`, which opens the link under that cursor.
5. An SSH agent, if the key has a passphrase. The requirement came with faster Bash commands on some PCs of this kind.